Gareth administers Claude for a logistics company on an Enterprise plan. An employee asks why a friend at a smaller firm can already use the new shared board and spreadsheet features while she can't find them.

The defaults differ by plan. When Anthropic introduced Claude Whiteboards, Claude Sheets, and Claude Data on November 10, 2026, all three were on by default on Team plans. On Enterprise plans, Whiteboards and Sheets, both in beta, are off by default, and Claude Data was set to turn on by default on November 20, 2026. If the friend's firm is on a Team plan, that accounts for the difference.

Admins can change these settings anytime in Organization settings > Artifacts. Gareth can go there to switch on Whiteboards and Sheets for his company, or to change the setting for Claude Data.